**Network and file access keys in Claude Desktop on 3P**

`allowedEgressHosts`, `allowedWorkspaceFolders`, `blockReadsOutsideWorkingDirectories` and `skipWebFetchPreflight` manage network and file access in Claude Desktop on 3P (third-party). Their names in the app are Allowed egress hosts, Allowed workspace folders, Block reads outside working directories and Skip WebFetch domain check. All are in the Capabilities category and carry the Admin Console badge, so they also work with Admin Console deployments. Before version 19.28495.0, `allowedEgressHosts` was named `coworkEgressAllowedHosts`.